Three different chores land on one engineer at a chemistry-homework helper: a recurring full check of the company's Access Transparency log, a narrower test that the log has only grown, and a way to test some events saved last quarter. Anthropic's `axt-verify`, the verifier for Claude Platform's transparency log (beta), has one command for each.

- `axt-verify run` does the full check, covering the checkpoint, the append-only proof and the events on the Activity Feed. This is the one to schedule, at least daily; hourly is reasonable.
- `axt-verify checkpoint` does only the checkpoint and append-only steps. A checkpoint is the signed statement that commits to every entry so far.
- `axt-verify events FILE` verifies events you already hold.

The saved events go to `events FILE`. It does not read the Activity Feed and does not touch the state file that `run` maintains.